**A Claude Code version range that gets ignored**

A maintainer can attach a Claude Code version range such as `">=2.1.0"` to a plugin entry in `marketplace.json`, but a malformed one is disregarded when Claude Code loads it. Writing the range as a bare string is one way to get it wrong:

```json
"engines": ">=2.1.0"
```

For that, `claude plugin validate` only warns that an object is required. Supplying the object with something other than a range inside is more severe and yields the Error `Must be a version range such as ">=2.1.0"`. The range belongs at `plugins[i].engines.claude-code`.